Keeping a searchable record of past message sweeps in Claude Cowork takes one extra setup step. By default, the topic-grouped roundup of unread Slack, Teams and Gmail messages remains in the chat, since connectors do nearly all of the work. A user who wants every day's result stored as a file like `sweep-2026-04-24.md` opens the Claude desktop app and grants Claude access to a notes folder, for instance Notes / Inbox-Sweeps, as the working folder.